`client.Beta.Organization.ClaudeTag.Bundles.Repositories` in the Anthropic Go SDK is a beta resource with only a `Get` method and an `Update` method listed. The first issues GET and the second issues POST, both against `/v1/organizations/claude_tag/bundles/{bundle_id}/repositories`. Callers supply `ctx`, a `bundleID` string naming the Claude Tag bundle, and a method-specific params struct. The result type for both is `*anthropic.BetaClaudeTagBundleRepositories`.

```go
client.Beta.Organization.ClaudeTag.Bundles.Repositories.Get(ctx context.Context, bundleID string, query anthropic.BetaOrganizationClaudeTagBundleRepositoryGetParams) (*anthropic.BetaClaudeTagBundleRepositories, error)
client.Beta.Organization.ClaudeTag.Bundles.Repositories.Update(ctx context.Context, bundleID string, params anthropic.BetaOrganizationClaudeTagBundleRepositoryUpdateParams) (*anthropic.BetaClaudeTagBundleRepositories, error)
```